A platform developer at a software vendor defines a `tenant` property once and reuses it across many Model Context Protocol (MCP) tools through `$ref`. She wants the tenant value to reach the gateway as an HTTP header, and she expects to maintain a lookup table pointing to every place the property appears.

No table is needed. SEP-2243, the MCP header proposal for the Streamable HTTP transport created 2026-02-04, puts the `x-mcp-header` annotation (which marks a parameter for mirroring into a header) in the property definition itself. When schemas are composed, extended or referenced using `$ref`, the annotation travels along, so she adds it to the shared definition.

Her table resembles the alternative that the proposal rejected. A separate metadata structure would have required synchronization logic plus a mapping mechanism such as JSON Pointer or property paths, adding complexity and potential errors. Post-finalization changes appear in the current MCP specification.